**About seven points of pass rate on Claude Haiku 4.5**

Task pass rates climbed roughly 7 percentage points when Anthropic tested Claude Haiku 4.5 as an executor and reminded it, through an extra user message, that it had not yet consulted its advisor. The executor is the lower-cost model doing the work; the advisor is the stronger model it can call through Claude's beta advisor tool (type `advisor_20260301`). Other families responded differently, with no measurable movement on Sonnet and a slight decline on Opus. Deciding whether to send this reminder, called the mid-conversation nudge, therefore begins with which family the executor belongs to, and Haiku is the target.